**`plugins/agent-plugins/<slug>/`**

In the anthropics/financial-services repository, `plugins/agent-plugins/<slug>/` is the folder for one named agent's plugin, where `<slug>` stands for the agent's short name.

```
plugins/agent-plugins/<slug>/
├── .claude-plugin/plugin.json
├── agents/<slug>.md
└── skills/
```

`.claude-plugin/plugin.json` is the plugin's metadata file. `agents/<slug>.md` is the canonical system prompt, a single source used by both wrappers: the Claude Cowork plugin and the Claude Managed Agent template. `skills/` holds bundled copies of skills that are synced from `vertical-plugins/`.